A quality manager fears that a quote will go out promising a bore tolerance the shop has never achieved on that process, and that she will learn about it only after the order arrives.

The quote-build skill in Claude for Manufacturing puts capability flags before any price. Claude carries forward the `constraint_violations` on the intake form (the record of the customer's inquiry) and checks every tolerance on the geometry estimate against demonstrated capability in the Plant context, the plant's configuration block. A tolerance tighter than the plant has demonstrated on that process is flagged by name, value and capability on the internal sheet. It also appears in the assumptions as a plain statement of what is quoted.

The skill explains the ordering this way: pricing a tolerance first and flagging it after is how a plant commits to a tolerance it has never held.